**`where it leads couldn't be worked out`**

Claude Code can give this reason in an `Instruction file not loaded` notice, which reports an existing memory file that wasn't loaded. One example of a cause is a file that is a link leading back to itself, directly or through other links. Check whether the file named in the notice is such a link. If it is, point the link at a file that exists or put a regular file in its place, and then start a new session.